# Design note: shaping Claude's answer with prefill or with a tool

A quiz service built on the Claude API wants predictable answers to multiple-choice questions. Two techniques are under consideration.

**Option A: prefill.** When the last entry in `messages` has the `assistant` role, the response picks up immediately where that content stops, so the developer constrains part of the reply.

```json
[
  {"role": "user", "content": "What's the Greek name for Sun? (A) Sol (B) Helios (C) Sun"},
  {"role": "assistant", "content": "The best answer is ("}
]
```

The risk is model support. If a model doesn't support prefill, creating a message that ends on a partial `assistant` response fails with a 400 error.

**Option B: a tool definition.** Tools are commonly used to run client-side tools and functions, but they apply more generally whenever the model should produce a particular JSON structure. The service could define a tool whose `input_schema`, a JSON schema, describes the answer it wants:

```json
{
  "name": "record_answer",
  "description": "Record the letter of the chosen answer.",
  "input_schema": {
    "type": "object",
    "properties": {"choice": {"type": "string"}},
    "required": ["choice"]
  }
}
```

The model may then return a `tool_use` block whose `input` has that shape.

**Message format.** Under either option, `content` may be one string or an array of typed content blocks. Writing `"content": "Hello, Claude"` means the same as `"content": [{"type": "text", "text": "Hello, Claude"}]`, so the service uses plain strings.

**Decision.** The service adopts Option B, since it wants JSON and does not want to depend on prefill support. It sizes requests with `POST /v1/messages/count_tokens`, whose total includes tools.